**Q: I've restarted our Claude Code self-hosted Agent Proxy with a new CA and it came up fine. Is it okay to wipe the old certificate files now? I hate leaving that stuff around.**

Wait for one more signal: a session that works through the proxy. Until then, the old files are your way back. This applies to a replacement of either certificate authority (CA), serving or interception.

Once a session has worked through the proxy, clean up in two places. Delete the old files, and remove the old CA from the runners, which have been trusting it beside the new one. On a VM, the old files are the ones in `/etc/agent-proxy` with `-old` added to their names by the copy step.